Marco inherited a Python service that launches agents, and its dependencies were pinned some time ago. He has been asked to add a spending ceiling to each run, and he wants to know what to upgrade and whether a new header is involved.

The feature he needs is the session budget in Claude Managed Agents, an enforced spend cap on a single session. Budgets use the standard `managed-agents-2026-04-01` beta header. In the Python SDK, the `budget` parameter and the cost fields on `session.usage` need `anthropic>=0.121.0`, so Marco upgrades the package first:

```
pip install -qU "anthropic>=0.121.0"
```

```python
import anthropic

BETAS = ["managed-agents-2026-04-01"]
client = anthropic.Anthropic()
```

He then passes `betas=BETAS` on calls such as `client.beta.sessions.create`, which is where the `budget` field is set.